Kenji is putting an MCP server in front of AWS Step Functions and has started sketching his own record for tracking each slow run: some identifier, a state, an expiry. He would rather match something clients already understand.

The task primitive from SEP-1686 (Tasks, created 2025-10-20) fits. That proposal is a historical record of the experimental tasks feature in the `2025-11-25` Model Context Protocol specification, and it defines a task as the execution state of a request. Four pieces of metadata describe one:

- `taskId` is the task's unique identifier.
- `keepAlive` is the time in milliseconds that results stay available after completion.
- `pollFrequency` is the suggested time in milliseconds between status checks.
- `status` is the current state of execution.

Kenji can map his record onto these fields, storing both durations in milliseconds. He should know that the draft specification moves tasks to the `io.modelcontextprotocol/tasks` extension (SEP-2663).